**`VideoCanvasManager::UnsubscribeFromUser()`**

`UnsubscribeFromUser()` removes one remote participant's video in the Zoom plugin's Windows Video SDK example. If the user has no window, it does nothing. Otherwise it begins with `canvas->unSubscribeWithView(hwnd)`, passing the same window that the subscription used. The window is then destroyed, the user is dropped from both `m_userCanvases` and `m_userWindows`, and `UpdateLayout()` is called.

```cpp
auto canvasIt = m_userCanvases.find(user);
if (canvasIt != m_userCanvases.end()) {
    IZoomVideoSDKCanvas* canvas = canvasIt->second;
    if (canvas) {
        canvas->unSubscribeWithView(hwnd);
    }
    m_userCanvases.erase(canvasIt);
}

// Destroy window
DestroyVideoWindow(hwnd);
m_userWindows.erase(it);
```